An engineer's deployment agent on Opus 5.5 makes several tool calls in a row before the human types again. She sends a reminder after the first tool result and expects it to last until the operator's next typed message, but it is gone one tool call later.

```json
{"role": "system", "clear_at": "next_user_message", "content": "Report the rollout percentage."}
```

This is how turn-scoped system messages work in the Claude API (beta `mid-conversation-system-clear-at-2026-08-21`). The "next user message" is not limited to something a person wrote. A user message holding only `tool_result` blocks counts, so returning the second tool's output clears the reminder, and a cleared message renders nothing.

She should append the reminder after the particular `tool_result` message it applies to. The cleared copy stays in the history byte for byte, since Opus 5.5 has preserved thinking and checks later `thinking` blocks against everything sent before them.